**I applied our Claude Enterprise MCP tunnel manifests with Kustomize, so neither the Helm nor the Compose check commands seem meant for me. Which do I use?**

Use the Helm ones. Installs made with `kubectl apply` (Kustomize counts) or with Argo CD follow the Helm instructions wherever their tool has no instructions of its own. Unless a step states otherwise, Helm commands assume `values.yaml` and the name `mcp-tunnel`, while Docker Compose commands are run from the install's deployment directory. If your install has a different name, substitute it for `mcp-tunnel` in every step and command, linked procedures included. For an install named `sales-tunnel`:

```bash
kubectl -n sales-tunnel get pods -l app.kubernetes.io/component=gateway
```